**Needing threads and MCP from a third-party cloud**

A team that wants Claude message threads and the MCP connector from Amazon Bedrock, Vertex AI or Microsoft Foundry has a single choice, Foundry, where both are betas. Threads need the beta header `message-threads-2026-08-12`, and using server-side `fallbacks` with one is documented only for the Claude API. Before committing, the team should confirm that it can manage without Message Batches, the Models API, Managed Agents, self-hosted sandboxes, the advisor tool, `inference_geo` and OpenTelemetry API spans sent to destinations, because Foundry supports none of them.